The `--web` option of the `claude mcp add` command in Claude Code adds a remote MCP server to a claude.ai account as a connector. As of the claude.com changelog entry dated Dec 3, 2026, the option is available to people who are signed in with claude.ai on one of five plans: Pro, Max, Ultra, Team, or Enterprise. Availability is further limited to eligible setups.